A Ruby script that writes product blurbs for a vinyl-record shop is moving to a fresh, minimal container. Its developer wants to leave out Microsoft's command-line tool, since she remembers it being labeled optional.

For Claude in Microsoft Foundry in general, the Azure CLI is optional. Its job is to issue Microsoft Entra ID tokens:

```bash
az account get-access-token
```

Her case may be the exception. With Anthropic's Ruby SDK, Entra ID authentication works by passing the client a token provider, which supplies the tokens. The provider that Anthropic gives as its Ruby example for Microsoft Entra authentication gets those tokens from the Azure CLI. If her script uses that provider, the container needs the Azure CLI installed alongside the SDK:

```bash
bundle add anthropic
```